**I'd like to validate payload sizes client-side before calling the Claude API directly. What thresholds should I code in?**

The ceiling depends on the endpoint. For the first-party Claude API, ranked from most generous to tightest:

1. Files API: 500 MB
2. Message Batches API: 256 MB
3. Messages and Token Counting: 128 MB
4. Sessions, Agents and Environments (the beta Claude Managed Agents APIs): 32 MB

Handle the server-side failure too: a request over its limit is rejected with HTTP status 413 and the error `request_too_large`. These numbers hold for the first-party API only. Cloud platforms such as Amazon Bedrock have their own limits, so key your thresholds on the platform as well as the endpoint.